**Numbers Game – Square: payouts and processing fees, how are they handled?**

The Numbers Game – Square plugin books them by matching each Square payout to the bank and recording that payout's processing fees. The plugin, which appears in the Claude marketplace as NumbersGame MCP Square, lists this as its own request to make to Claude ("Book payouts and fees"), alongside booking the month's sales as a summary journal per location. It is built for accounting firms, and the booking goes into the client's QuickBooks Online or Xero books. Numbers Game says that it keeps a record of what was booked, so nothing is booked twice.